Preparing a Monday briefing, an engineering director wants a short list of lessons from a company that has shipped a tool for building AI agents.

The Cresta team, which built the agent builder Conductor on the Claude Agent SDK, offers four best practices:

1. **Dogfood your products.** Use them internally first, as Cresta did with Conductor.
2. **Focus on your unique advantages.** Cresta contributed its conversation data and understanding of customer experience, and took what it could off the shelf from the Agent SDK.
3. **Decide what parts of your agent need to be deterministic.** Harden enterprise-critical workflows that can never go wrong and leave the rest flexible.
4. **Recognize that getting to production is the easy part.** The team puts the initial build at only about 20% of the effort.

Each item turns into a question she can put to her staff about their own agent project.